**Wrappers that fill in every sampling default**

A helper function that always sends default sampling values can break every call it makes to Claude Opus 4.6, Sonnet 4.6, Opus 4.5, Haiku 4.5, Mythos Preview, or Claude 4.7 and later models. The Claude API answers with a 400 error because two fields are present at once, whatever they hold. Those fields are `temperature` and `top_p`, and one of them must go. Keeping `top_k` beside the remaining one is fine where `top_k` is accepted.